**Q: Our Claude Tag sessions run on our own runner pool rather than Anthropic's cloud. That makes them "local" sessions in the Compliance API, right?**

No, they are still remote sessions. In the Compliance API, which serves session transcripts to Claude Enterprise organizations, the remote family includes Cowork sessions started on claude.ai web or mobile and Claude Tag sessions started in Slack. These run in the cloud in Anthropic-managed environments, and Claude Tag sessions can also run on a self-hosted runner pool. Either way, you find Claude Tag sessions through the remote session endpoints under `/v1/compliance/apps/sessions/remote`.

The local session endpoints are for sessions that run on a user's own machine, such as Cowork in Claude Desktop. Coverage of some products is in beta.